WIF, short for Workload Identity Federation, is an authentication method for the Claude API built on short-lived OpenID Connect (OIDC) tokens. The tokens come from an identity provider (IdP) that the organization already operates. AWS IAM and Google Cloud are two such providers, and any standards-compliant OIDC issuer also qualifies. WIF is meant for workloads, meaning software that calls the Claude API, and it lets them prove who they are with identity tokens from their own provider.